**Q: I thought the Claude Desktop configuration we deploy was the only set of settings involved. Do Code sessions pull anything else once we point Claude Desktop on 3P at the Claude API?**

They do. When Claude Desktop on 3P uses the Claude API as its inference provider (`inferenceProvider` set to `anthropic`), Code sessions also ask Anthropic for the Claude Code server-managed settings. The settings requested are those of the organization that owns the credential in use, whether that credential is a Claude Console sign-in, a static API key, or one fetched by a credential helper.

Your Claude Desktop configuration is therefore not the only input for Code sessions. The server-managed settings combine with it, so review what the credential-owning organization has set for Claude Code when you plan the deployment.